**Choosing a mode for just one session**

Sometimes a single Claude Code session should begin with a different level of oversight, with no settings file edited. Choose the mode on the command line at startup. To explore a codebase before changing it, run `claude --permission-mode plan`. To answer permission prompts yourself, run `claude --permission-mode default`, which is Manual mode. Non-interactive runs started with `claude -p` accept this same flag, `--permission-mode`.